**Q: Can't I just keep reading eval failures to find out why my Claude app is slow and expensive? The quality hill-climb worked that way.**

There are dedicated follow-up workflows with a different starting point. If your `/claude-api hillclimb` goal was neither cost nor latency, and either still matters to you, move on to one of these:

```
/claude-api cost-optimize
/claude-api latency-optimize
```

The hill-climb worked from the eval's failures. `cost-optimize` starts from where the money goes, and `latency-optimize` starts from where the time goes. Your existing eval stays in use with a new job: both workflows run it to check that quality holds while cost or latency comes down.